# Decision guide: when to add an Azure Key Vault key on Claude Enterprise

A customer-managed encryption key (CMEK) on Claude Enterprise covers the entire organization, and each organization can add just one. An Owner or Primary Owner should settle these questions before adding an Azure Key Vault key.

**Is this a trial?** Use a separate organization for it. Adding the key turns off or changes some features for every user.

**Is this the key to keep?** Adding a key is irreversible. It can't be removed from the organization or exchanged for another. Should the key be deleted, Anthropic has no way to recover the data under it.

**Are the Azure details in hand?** The form needs three values from whoever created the key: the vault URI, the key name, and the tenant ID.

Once those answers are clear, the procedure is short:

1. In claude.ai, open **Data and privacy** under **Organization settings** and find **Encryption keys**.
2. Click **Add key**, type a **Display name**, and choose **Azure Key Vault**. Select the checkbox stating that you have read the CMEK documentation, then click **Continue**.
3. Confirm that the key carries the **Organization tag** displayed in the dialog box. Complete **Vault URI**, **Key name**, and **Tenant ID**, keep **Client ID** blank, and click **Add**.
4. Allow up to 30 seconds for the check. **Encryption key configured.** signals success, and you click **Done**. **The encryption key couldn’t be added.** means you need to find the cause and retry.

Protection applies to data written from that point forward. Tell users which features changed.